The `items` list of the `anthropic_beta_agents` data source, in the public beta Anthropic Terraform provider, holds one entry per Claude Managed Agents agent. Each entry has fifteen read-only attributes: `id`, `name`, `description`, `system`, `model`, `tools`, `skills`, `mcp_servers`, `multiagent`, `execution_identity`, `metadata`, `version`, `archived_at`, `created_at` and `updated_at`. `metadata` is a Map of String, and `created_at` and `updated_at` are timestamps in RFC 3339 format.

```hcl
data "anthropic_beta_agents" "all" {}

output "first_agent_name" {
  value = data.anthropic_beta_agents.all.items[0].name
}
```